**The "Shared with Me" tab in Claude**

The "Shared with Me" tab lists the Claude projects that other people have shared with a user, making them easy to find. In addition to the tab, the user receives an email notification when someone shares a project with them. Both are collaboration features of project sharing, which is available to organization members on Claude for Work plans (Team and Enterprise).